**Who owns this memory document: the agent or the configuration?**

Ask that question for every memory document you declare with the Anthropic Terraform provider. Sessions give agents the chance to rewrite documents, and a configuration that also controls the text can replace what they wrote. Where the answer is "the agent", tell Terraform to disregard differences in the content by adding this to the document's `anthropic_beta_memory` resource:

```hcl
lifecycle { ignore_changes = [content] }
```